The UserTesting plugin is an entry in the Claude marketplace that connects UserTesting to an AI workflow. Its listing carries the tagline "Real customer insight in your AI workflow." Once the connection is in place, the listing says, users can build tests, launch them, and access customer insights without leaving the tools they already work in. The marketplace page offers an "Add to Claude" link for the plugin.